Most questions in a physics tutoring app are routine, but its "Hardest problem" button should make Claude try as hard as it can for that one answer. The developer scans the reasoning levels in Apple's Foundation Models framework and sees that the named ones go no further than high.

Claude for Foundation Models, the beta Swift package serving Claude through that framework on the OS 27 betas, offers a way past the ceiling. For the single request, pass a custom reasoning level whose string names the Claude effort level: `.custom("xhigh")` or `.custom("max")`. The name maps directly onto Claude's effort, provided the chosen model accepts that level.

This suits the button because it affects one request only. The alternative, the `fixedEffort:` argument on `ClaudeLanguageModel`, pins a level for every request and takes precedence over per-request reasoning hints, so the tutor leaves it unset.